The inventory-planner skill, part of Anthropic's small-business plugin in the GitHub repository anthropics/knowledge-work-plugins, adjusts for seasonality only when it has at least a year of sales history. With that much data, it compares the coming period against the same period last year and adjusts. With less than a year, the skill tells Claude to state that the history is short, leave the numbers unadjusted and ask the owner about their season. The skill calls a seasonal multiplier invented from nine months of data "a guess wearing a suit."